Enterprise workflows are among the capability areas in which Claude Fable 5 is ahead of Claude Opus 4.8. The category includes financial analysis, spreadsheets, slides, and documents. Three behaviors describe how Claude Fable 5 handles this work: it follows the instructions it is given, it stays within the scope of the task, and the output it produces is professional-grade.